**My parser crashed on `"period_to_date_spend": "12050.5"`. Why is there half a cent? And can I treat "0" as an inactive user?**

Metered usage isn't rounded to whole cents, so this field can carry fractions. In the Claude API's List Effective Spend Limits endpoint (`GET /v1/organizations/spend_limits/effective`, beta, Claude Enterprise organizations only), `period_to_date_spend` is what the member has spent so far in the current period. It's a non-negative decimal string in the minor unit of `currency` (cents for USD) with as many as three decimal places. Parse it as a decimal rather than an integer; `"12050.5"` in USD equals $120.505.

On your second question: no. The field also reads `"0"` when the spend reading is temporarily unavailable, so a zero alone doesn't prove the member spent nothing.